# The federation rule object

In the Claude API, a successful `POST /v1/organizations/federation_rules` answers with HTTP 200 and the newly created federation rule, an authorization rule that binds an external OIDC identity to Anthropic. The object has twenty top-level fields, which fall into five groups.

**Identity.** The `type` is `"federation_rule"`, and the `id` is a tagged ID like `fdrl_01SDCCSbTxrXDpWc1phhtcfK`. The `name` is the admin-chosen slug, and `description` is optional free text.

**Accepted tokens.** The fields `issuer_id` and `issuer_name` identify the issuer whose tokens the rule accepts. The nested `match` object states the conditions on the verified JWT through four fields: `audience`, `claims`, `condition` and `subject_prefix`. The `attributes` field is not yet supported and is always null.

**Minted tokens.** The granted scopes are in `oauth_scope` and the lifetime is in `token_lifetime_seconds`. The nested `target` object holds `service_account_id`, `type` and `service_account_name`; check its `type` before reading the other fields.

**Workspaces.** The list `workspace_ids` names the workspaces where the rule is enabled, `workspace_id` is the legacy single-workspace binding, and `applies_to_all_workspaces` enables the rule everywhere in the organization. When that flag is true, `workspace_ids` is ignored at exchange time.

**History.** Three timestamps pair with three actors: `created_at` with `created_by_actor_id`, `updated_at` with `updated_by_actor_id`, and `archived_at` with `archived_by_actor_id`. A rule whose `archived_at` is set rejects token exchange.

Prefixes tell the tagged IDs apart:

| Prefix | Refers to |
|---|---|
| `fdrl_` | federation rule |
| `fdis_` | federation issuer |
| `svac_` | service account |
| `wrkspc_` | workspace |